When an on-demand runner in a Claude Code self-hosted environment never registers, Anthropic asks again under a new order ID. Your provisioning code has no second attempt to make, since each order ID is allowed a single created workload at most, and the `spawn-runner` hook is required to leave retries of the workload alone. Self-hosted environments are offered in public beta on Team and Enterprise plans. The wait before the re-request is set by the orchestrator's `--expected-spawn-seconds` value.